Between the moment an agent changes a memory file and the worker's next sync, the change exists only on the sandbox's disk. This is normal for memory stores on self-hosted Claude Managed Agents environments (beta), where the worker you run is responsible for uploading. An SDK worker (`EnvironmentWorker`) has a second upload point, the moment the session turns idle. The local-only behavior belongs to `write` and `edit`, the same file tools the agent applies to ordinary files in its working directory.